Storing the wrong credential for an MCP tunnel client in Claude Enterprise, such as a setup token or a different kind of key, leaves that credential working even after you fix the mistake. It should be revoked, but only once you've looked for other things that depend on it, since they lose access on revocation. The tunnel client itself needs a replacement connect token, after a look at the token's status on the tunnel's page in claude.ai. These steps answer the tunnel client log entry `HTTP 401 Unauthorized`.